**`BetaSpendLimitIncreaseRequestResolution`**

`BetaSpendLimitIncreaseRequestResolution` is the type that describes how a spend limit increase request was resolved in the Claude API's beta organization resource. It is a union with two members: `BetaSpendLimitIncreaseRequestDecisionResolution` and `BetaSpendLimitIncreaseRequestAutoApprovalResolution`. Where `BetaSpendLimitIncreaseRequestResolvedBy` says who approved or denied a request, this type says in what way the request was resolved.

```
BetaSpendLimitIncreaseRequestResolution = BetaSpendLimitIncreaseRequestDecisionResolution or BetaSpendLimitIncreaseRequestAutoApprovalResolution
```